**Q: How do I start a Managed Agents session from the command line and grab its ID for later commands?**

With the preview `ant` CLI, use `ant beta:sessions create`. Pass the agent with `--agent`, the environment with `--environment-id`, and a label with `--title`. Adding `--format json` produces JSON output, and piping it to `jq -r .id` extracts the session ID. The Code with Claude 2026 workshop "Agents that remember" stores the ID in a shell variable like this:

```bash
SES_A=$(ant beta:sessions create --agent "$AGENT" --environment-id "$ENV" \
  --title "Write test (no memory)" --format json | jq -r .id)
```

In that workshop, `$AGENT` and `$ENV` are set by running `source .bootstrap-vars` after the bootstrap script, and later commands pass the captured value as `--session-id "$SES_A"`.